A market-research startup runs its agent's code in a container on its own servers and has firewalled that container tightly. The founders notice the agent can still search the web and read pages from sites the firewall would block.

In Claude Managed Agents, `web_search` and `web_fetch` run on Anthropic's servers. Self-hosted environments, created with `config: {type: "self_hosted"}` so that `bash`, file operations and code execute in the developer's infrastructure, do not limit these tools. Cloud environments with `unrestricted` networking do not limit them either. It is `limited` networking that applies the environment's `allowed_hosts` list to them.

The startup controls the tools on the agent instead. On each tool's `configs` entry in the agent toolset, it can set `enabled: false` if the job does not need the web, or use the `allowed_domains` and `blocked_domains` lists to shape which sites are in reach.